The earnings-analysis skill, found in Anthropic's anthropics/financial-services repository, includes updated estimates among the critical requirements of an earnings update report. It tells Claude to update forward estimates based on the quarter's results. The report must show the old estimates against the new ones clearly, and it must explain what changed and why.